**MCP Inspector in a container: secrets gone after every restart. Bug?**

No, that is the intended fallback. When the MCP Inspector finds no keychain inside a container and its secrets directory is not on a mounted volume, it selects the `memory` secret store, which lasts for the current session only. The reasoning is that a file written to the container's writable layer would be lost anyway.

To keep secrets, mount a volume on the secrets directory. The Inspector then falls back to the file store, and that survives a restart. The file is unencrypted unless you supply a key, preferably through `MCP_INSPECTOR_SECRET_KEY_FILE`, which is what Docker and Compose secrets are for.